"A forecast built on eleven uncategorized transactions is a forecast built on a guess, and the owner deserves to know which they are getting." That reasoning explains why Anthropic's small-business plugin has Claude wait for the owner's sign-off on a month-end close before forecasting, and, when flagged items are still unresolved, list them and ask whether to go ahead regardless. The rule is the hard gate before Step 2 of the close-month skill.